Does a developer have to do anything extra so that Claude can reason between one tool call and the next? On the Claude API, the answer turns on how thinking is configured. A request that uses adaptive thinking gets this behavior automatically. A request that uses manual extended thinking gets it only where the chosen model supports it, so the model needs checking. The behavior in question is named interleaved thinking.